# Briefing: irregularities in Zoom's classic OAuth scope names

**Subject.** The partner-built Zoom plugin for Claude, in anthropics/knowledge-work-plugins, carries a list of Zoom's classic OAuth scopes (permission names) taken from Zoom's developer docs. Several entries cannot be guessed from their neighbors.

**Singular and plural co-editor scopes.** The Zoom Events write scope has no "s" after "coeditor", and the read scope has one:

```
zoom_events_coeditor:write
zoom_events_coeditor:write:admin
zoom_events_coeditors:read
zoom_events_coeditors:read:admin
```

The first two are associated with Add or remove event co-editors. The last two are associated with List coeditors.

**An `:admin` suffix with an unchanged API list.** Five Zoom Events families, namely access links, attendee actions, basic events, co-editors and email, are offered both plain and with `:admin`. Within each pair the associated APIs match. `zoom_events_basic:read` and `zoom_events_basic:read:admin`, for example, name the same two APIs, so the API list alone does not distinguish them.

**A `:master` suffix for Clips.** The Zoom Clips entry ends in `:master` and concerns sub-accounts. `clips:read:master` views sub-account clips info and is associated with List all clips and nothing else.

**Scopes with a description only.** Three entries have no associated APIs:

| Group | Scope | Description |
|---|---|---|
| Zoom AIC | `aic_archive:read:admin` | View all user's AIC archive files |
| Zoom Auto Dialer | `dialer:read:admin` | View Dialer |
| Zoom Auto Dialer | `dialer:write:admin` | Manage Dialer |

A lookup that starts from an API name will not lead to these three scopes, because no API is listed beneath them.